An engineer at a game-modding service is about to launch an agent that builds and tests scripts in an isolated container for each studio, with every studio paying for its own Claude calls. The technical design is finished, and she asks whether anything should be read before switching it on.

One item should come first. Her design uses Linked billing, part of Claude Platform OAuth, which is in beta: each linked customer has an OAuth access token that can bill only that customer. Before running an agent in a sandbox with such a token, read section 4.1(b) of the Linked Billing Beta Terms, published at https://www.anthropic.com/legal/linked-billing-terms.

If the wording leaves her unsure about something, the people to ask are her Anthropic account team. She reads that clause, sends any question to the account team, and then proceeds with the sandbox setup.